Contributing its work back to the broader developer community was the subject of active discussions between Agemo and Anthropic's API team, co-founder Osman Ramadan said in Anthropic's case study on CodeWords, Agemo's chat-based automation platform. In the same remark he named what the company was using as its starting point for that product: the Claude Agent SDK.